The Clinical Trial Forecast skill's claim-extraction prompt, part of Anthropic's anthropics/life-sciences repository, spells out which quantitative facts Claude should extract from a forecast report when they carry a recommendation or an estimate. It names eight kinds: trial design facts, prior-phase results, placebo rates and attrition, precedent effect sizes, attenuation factors, failure-mode rates, regulatory rules and timelines, and costs.